**What's this `x-should-retry` header on a Compliance API 500, and do I need to handle it myself?**

It marks failures that retrying can't fix. A Compliance API 500 carries `x-should-retry: false` when the failure is deterministic, meaning every further attempt fails in exactly the same way.

Whether you write code for it depends on your client. The Anthropic SDK honors the header automatically. A generic HTTP retry library that retries on every 5xx needs you to suppress the retry when the header is `false`. A Python check for a 500 response, given its headers:

```python
def should_retry_500(headers):
    return headers.get("x-should-retry") != "false"
```

A 500 that lacks `x-should-retry: false` is transient; retry it with exponential backoff from 1 second, doubling up to 60 seconds.